**Claude Opus 5.5 and Claude Fable 5.1: one-way compatibility**

Claude Opus 5.5 and Claude Fable 5.1 share thinking blocks in a single direction. Claude Fable 5.1 reads what Claude Opus 5.5 produced, and so does Claude Mythos 5.1, so a move up to either keeps the earlier reasoning. Claude Opus 5.5 reads nothing from Claude Fable or Claude Mythos models. Going from Claude Fable 5.1 to Claude Opus 5.5 is therefore a downgrade: the blocks are dropped as `model_binding_mismatch`, and the request returns 200 whether `prefix_mismatch_behavior` is `"error"` or `"drop_block"`.